**Rare short breaks in a data-analysis chat**

Analysts using a spreadsheet assistant built on Claude Sonnet 5.5 reply quickly, apart from one or two breaks per twenty turns, none beyond about 25 minutes. The developer wants the large repeated context to stay discounted across them.

Claude's prompt cache expires after 5 minutes by default; a 1-hour duration costs more to write. A third option is the keep-alive request: re-send the previous request and headers with `max_tokens` at 0 and `stream` removed, within 4 minutes of its start and every 4 minutes afterwards.

On Claude Opus 5.5 and Claude Sonnet 5.5, keep-alive is preferred when only 1 or 2 gaps in 20 fall between 5 minutes and an hour and none passes about half an hour. At default effort, measured with `max_tokens: 1` requests, it saved 8% to 16% on Claude Sonnet 5.5 and 8% to 13% on Claude Opus 5.5 versus 1 hour.